**Glossary: easily confused names in Go batch code for Claude**

The entries below cover identifiers and values from the Message Batches API, which runs Messages API requests asynchronously, as they appear in the Claude Go SDK.

**`anthropic.Int`.** A helper that sets the `Limit` field when listing batches, as in `Limit: anthropic.Int(20)`.

**`BetaMessageBatchNewParamsRequest`.** One request inside a batch created through `client.Beta.Messages.Batches`, the service for batches that need a beta feature.

**`BetaMessageBatchNewParamsRequestParams`.** The parameters of such a request. The name differs from the previous entry only by the trailing `Params`.

**`BetaMessageParam`.** The type of the values in the `Messages` field of `BetaMessageBatchNewParamsRequestParams`. It takes the place that `MessageParam` holds in a standard batch request.

**`"canceling"`.** The `ProcessingStatus` on the batch object returned by a successful `client.Messages.Batches.Cancel` call. Code that expects `"canceled"` in that returned object is looking for the wrong word. A separate type, `MessageBatchCanceledResult`, shows up later among the per-request results.

**`MessageBatchListParams`.** The params struct given to `client.Messages.Batches.ListAutoPaging` when iterating over existing batches. It contains `Limit`:

```go
iter := client.Messages.Batches.ListAutoPaging(ctx, anthropic.MessageBatchListParams{Limit: anthropic.Int(20)})
```

**`output-300k-2026-03-24`.** The name of a beta for very long outputs in a batch. With it, the cap on `max_tokens` becomes 300,000. The effect is restricted to supported models. Claude Opus 5.6 is not one of them, and Claude Sonnet 5.6 is not one either. Because it is a beta, a batch that uses it is built from the `Beta` request types listed above.